Stitching streamed log events back into readable conversations has consumed a sprint at an agricultural drone maker on Claude Enterprise. The developer wants to open a finished Claude Code or Cowork session and read what was asked and answered, and so far rebuilds it from the team's telemetry collector.

OpenTelemetry logging can indeed capture prompts and responses. For retrieving the content of Cowork and Claude Code sessions, though, Anthropic recommends the Compliance API. It returns retained per-session transcripts from Anthropic on request, and it works with the Compliance Access Key the organization already has, provided the key carries the relevant scope. Local session endpoints cover sessions on users' machines, captured while users are signed in with their Claude Enterprise account. Remote session endpoints cover sessions such as Cowork started on claude.ai web or mobile.